An account manager at Anthropic is due on a call with an optical retail chain, and the chain's developer has drafted a talking point: "Our current organization holds no health data." She hopes that saying so will speed up access for a new store-inventory assistant on Claude Platform.

Her company has two arrangements with Anthropic: a Business Associate Agreement (BAA) and Legacy zero data retention (Legacy ZDR). When both are present, the way to use Enterprise Frontier Safeguards (EFS, a beta program) is in a new organization. The talking point has to go. A company in this position shouldn't confirm that its current organization is free of protected health information (PHI), and the warning covers both channels: the Verification Portal, where companies apply, and the account team. She should plan the inventory assistant for a new organization.